A cautious CTO is asked to let an AI respond to production alerts. She wants to know what it would do with each one and where her engineers would still decide.

Anthropic's "The Claude Tag guide for startups" (November 13, 2026) describes on-call setups in which @Claude has been added to a Slack triage channel as first responder. Claude reads each item as it lands, investigates the codebase and the tools it has access to, and shares what it found. The next step depends on the fix. If the fix is contained, Claude opens a draft PR (pull request). If it is not, Claude routes the issue to the right person with the investigation attached.

In these setups, a person reviews each fix before it merges. Only genuinely new problems need someone to start the investigation themselves.